A news publisher runs a fact-checking agent and a headline agent on Claude Managed Agents, and both call the same content-system MCP server. The developer is about to create one vault per agent, fearing that a shared vault would make the two look identical to the server.

That duplication isn't needed for identity under workload authorization grants (WAG), a by-request beta on the Claude API in which an agent authenticates as itself. A `wag` credential says which server to call and nothing about who is calling.

When both agents use one vault, each grant (the short-lived JWT that Anthropic signs and exchanges for a token) carries the calling agent's own ID. Each agent also receives a separate access token. She can create a single vault, add one `wag` credential for the content server, and reference that vault when starting either agent's sessions.